**Names of the two clearing strategies, plus whatever header unlocks them?**

Tool result clearing is `clear_tool_uses_20250919`. Thinking block clearing is `clear_thinking_20251015`. Both are strategies of context editing on the Claude API, which is in beta and enabled with the header `context-management-2025-06-27`. The three identifiers carry three different dates, so copy each one exactly.

Here is tool result clearing with default settings in the Python SDK:

```python
response = client.beta.messages.create(
    model="claude-opus-5-6",
    max_tokens=4096,
    messages=[{"role": "user", "content": "Search for recent developments in AI"}],
    tools=[{"type": "web_search_20250305", "name": "web_search"}],
    betas=["context-management-2025-06-27"],
    context_management={"edits": [{"type": "clear_tool_uses_20250919"}]},
)
```

The beta header value goes in `betas`, and the strategy name goes in the `type` field of an entry in `edits`.